Up to 2000 characters of free text can be attached to a service account when it is created through the Claude API, for example a note on which workload the identity represents. Supplying the text is optional: the value can be a string, it can be null, or the field can be left out. In the body of Create Service Account (`POST /v1/organizations/service_accounts`), this text goes in the `description` parameter.